A backend developer at a logistics company has been copying functions out of her editor, pasting them into a browser chat, and pasting the answers back by hand. When an answer breaks something, she has no easy way to see what changed. She wants the assistant to work where her code already lives.

The Claude Code extension for VS Code fits this. After she installs it and signs in, she can chat with Claude inside the editor, add files to the conversation, and switch between models. She can review the edits Claude makes and undo them, which replaces her manual copy-and-compare routine. The extension also lets her manage sessions, meaning her past and running conversations, and connect other tools: MCP servers, plugins, and Chrome.